Function Health is a listing on the Claude marketplace, found at claude.com/marketplace/plugins/function. Its short description reads "Lab test insights, health answers, nutrition plans," and the page offers an "Add to Claude" button. The listing is meant for members of Function, a lab testing service. According to the listing, those members can securely view their lab test results, ask health questions, and get nutrition plans.